**My team keeps arguing over how bad an incident has to be before everyone drops what they're doing. How does the incident skill in Anthropic's Engineering plugin grade that?**

The incident-response skill in Anthropic's Engineering plugin uses four severity levels, each paired with a response time. SEV1 means the service is down and all users are affected, and it calls for an immediate, all-hands response. SEV2 covers a major feature that is degraded with many users affected, with a response within 15 minutes. A minor feature issue affecting some users is SEV3, to be answered within 1 hour. Cosmetic or low-impact issues are SEV4 and are handled the next business day. Only SEV1 is marked all-hands.